An administrator who tries to store a token or API key in a request header, or to select the Claude API as the inference provider, will have the value refused when Claude Desktop is managed from the Enterprise Admin Console. The keys involved can be held by the console, but these particular values cannot. The refusal comes from the console's hosted configuration for third-party (3P) deployments, and these two cases are examples of the values that it turns away.